**Upgrade checklist for skill, plugin and routine authors: Claude Code 2.1.271**

Use this list when moving to Claude Code 2.1.271, which was released on September 14, 2026.

- **Recheck inline shell commands.** Skills and slash commands can embed shell commands with `!`. In auto mode, the mode in which a safety classifier reviews actions, the release moved these commands from the classifier to default-mode permission rules. Look at which rules match each command. A command left undecided by the rules ran as a reviewed tool call.
- **Know which hosts each command contacts.** For auto mode with sandboxing, Bash, PowerShell and Monitor gained `allowed_domains` on each command. The needed hosts were reviewed with the command and opened only for it. Hosts outside that list were refused.
- **Choose how to approve plugin commands.** Both `claude plugin install` and `claude plugin update` gained `--accept-command <sha256>` as an alternative to `-y`. Run with `--json` first, since the flag accepted exactly the command that such a run displayed.
- **Expect different guidance from the `claude-api` skill.** The skill bundled with Claude Code was updated to turn on `eager_input_streaming` for streaming custom tools and to begin deliverable-shaped Managed Agents work with `user.define_outcome`.
- **Update instructions that describe the Routines page.** On claude.ai/code (Claude Code on the web), the page lost its calendar view. It gained Yours and Templates tabs and two-column routine cards showing run status.